**Fairly new to this. On which Claude Managed Agents status events should I be reading `stop_reason`?**

Read it on the two idle events. `session.status_idle` carries a `stop_reason` for the session, and `session.thread_status_idle` carries one for an individual thread.

Thread status has three more events: `session.thread_status_running`, `session.thread_status_rescheduled` and `session.thread_status_terminated`. They report a thread's other transitions.

You will see thread status events mostly in multiagent sessions, where subagents run in threads of their own. They are not exclusive to that setup, though. The primary thread of a single-agent session also emits `session.thread_status_idle` when the session pauses at its budget, so keep a handler for it even with one agent.